**Worked example: sec-default in a Cowork cloud session**

Consider a Cowork cloud session that asks its organization for its managed settings. In such a session Claude Code seats `sec-default`, the built-in mod that keeps an organization's controls away from a person's plugins, by default.

*Step 1: a list appears.* A file in the session's container defines `prependPlugins`, the setting that lists the organization's prepend tier, and `sec-default@builtin` is missing from it. Elsewhere an organization's list decides the seat at every reload. Here the mod stays seated. A container file is the only place this session can get such a list, and the session is as able to write that file as its environment is, so the list is allowed to add a hold but never to lift one.

*Step 2: some answers arrive.* Anthropic's settings route replies that nothing is set, and the server names a Pro plan for the login used at launch. These are two of the four requirements for ending the default (a Free or Max plan would count too). The default continues until the other two are also met.

*Step 3: the rest checks out.* The login's organization matches the one the host launched the session for, and the host's plan variable either agrees or is absent. All four conditions now hold, so the default seating ends: it is known that nothing seats `sec-default`, just as in the terminal.

*Step 4: a policy is served later.* The served policy brings `sec-default` back.